**We have the Gmail MCP connected. My understanding is that `/litigation-legal:oc-status` still writes markdown files as well as making Gmail drafts. Correct?**

Correct. In the litigation-legal plugin from Anthropic's claude-for-legal repository, the command that drafts status requests to outside counsel writes markdown files into `oc-status/`. When the Gmail MCP server is authenticated, it also creates Gmail drafts in the user's inbox. The two outputs have different jobs: the markdown files are the persistent record, and the Gmail drafts are the action layer. The Gmail MCP is not bundled with the plugin and has to be configured in your environment. Without it, the output is written to files for manual sending.